Every page of a PDF that the school office sent to Mr. Alvarez is a certificate for a different student, and he needs a separate file for each child.

The `pdf` skill in the research-agent demo of anthropics/claude-agent-sdk-demos splits a document this way using pypdf. The loop runs over `enumerate(reader.pages)`, which yields each page with its index. A fresh `PdfWriter()` is created inside the loop, so each writer holds exactly one page. That page is written to its own file, named with `i+1` so that numbering starts at 1.

```python
from pypdf import PdfReader, PdfWriter

reader = PdfReader("input.pdf")
for i, page in enumerate(reader.pages):
    writer = PdfWriter()
    writer.add_page(page)
    with open(f"page_{i+1}.pdf", "wb") as output:
        writer.write(output)
```

Mr. Alvarez gets `page_1.pdf`, `page_2.pdf` and so on.